With spare GPU time on hand, a computational chemist considers running molecular dynamics (MD) on every designed binder and ranking by the outcome. Anthropic's binder-gauntlet skill gives MD a smaller role. Check A10, pose persistence, reports interface-contact persistence and pose RMSD spread across seeds, predictors and, optionally, short MD. It treats MD as a red-flag screen only, because the skill's authors know of no published evidence that it raises hit rates beyond A1-type filters, meaning re-prediction with independent structure predictors.

For a physical description of the interface, he can turn to check A11, physics-lite interface metrics. It reports buried SASA (solvent-accessible surface area), shape complementarity, interface H-bonds and salt bridges, buried unsatisfied polar atoms, and interface hydrophobic fraction. If Rosetta or FoldX is not used, these metrics are labelled uncalibrated.